**Response tiers in `bands.yaml`**

`bands.yaml` is the version-controlled config that defines the response tiers for the monitoring loop in Claude Academy's AI-native SDLC playbook. Each tier is a distance from a metric's mean, measured in standard deviations (σ):

- At 1σ, the detection script only logs.
- At 2σ, it invokes Claude read-only to diagnose.
- At 3σ, Claude may act, but only by opening a PR into the review gate or triggering a pre-approved runbook.

A slow-drift rule counts as 2σ.